For a climbing gym's route-description tool, a Ruby developer has written a little loader that looks for a Claude secret in several places and falls back to a string typed into the code.

The loader is unnecessary. In the Anthropic Ruby SDK, a client created without arguments resolves credentials itself from `ANTHROPIC_API_KEY`, `ANTHROPIC_AUTH_TOKEN` or a profile saved by `ant auth login`, the sign-in command of the `ant` CLI. This is the preferred form for local development, and it avoids hardcoding a key.

```ruby
require "anthropic"

# Preferred for local development
client = Anthropic::Client.new

# Only when a specific key must be injected
client = Anthropic::Client.new(api_key: "your-api-key")
```

Two cautions apply. A key that isn't scoped to one workspace must name one, by passing `workspace_id: "wrkspc_..."` on each `create` call. And through at least gem 2.22.0, the client reads an `ant auth login` sign-in but never renews it; `ant models list` does the renewal.